**Is hourly overkill for verifying our Access Transparency log? And what exactly goes in the scheduled job?**

Hourly is reasonable. Daily is the minimum. The job calls the `run` command of `axt-verify`, Anthropic's verifier for the transparency log (in beta), with your organization UUID and the path of a state file, where each run saves its progress for the next one:

```bash
export ANTHROPIC_COMPLIANCE_ACCESS_KEY="<your Compliance Access Key>"
axt-verify --org 25f6429a-3293-49bf-afed-cb312911554b \
  --state /var/lib/axt-verify/25f6429a-3293-49bf-afed-cb312911554b.state \
  run
```

Replace the example UUID with your own. Make sure the scheduler's environment really contains `ANTHROPIC_COMPLIANCE_ACCESS_KEY`, because that variable is the only place `axt-verify` looks for the Compliance Access Key. It never reads the key from a flag or a file.